Once a vault exists in Claude Managed Agents (beta), the next step is storing a user's MCP server token in it. In PHP, the token details go in an array with snake_case keys such as `mcp_server_url`, `access_token` and `expires_at`. The target vault and the label travel as camelCase named arguments, `vaultID` and `displayName`. With `$auth` holding that array, the Anthropic PHP SDK method is `$client->beta->vaults->credentials->create`:

```php
$credential = $client->beta->vaults->credentials->create(
    vaultID: $vault->id,
    displayName: "Alice's Slack",
    auth: $auth,
);
```